A populated `stop_details` in Claude Managed Agents points to a refused turn, one that a safety classifier declined, since every turn that wasn't refused gets `null` in that field. The inference doesn't run in reverse. Finding `null` isn't proof that the turn went through, because `stop_reason.type` can be the only sign of a refusal. This Python branch, working on parsed JSON values, falls back to the second field when the first is empty:

```python
if stop_details is None:
    refused = stop_reason["type"] == "refusal"
else:
    refused = "refusal" in (stop_details["type"], stop_reason["type"])
```